**Chat and session tags behave like project tags in requests**

A parent organization's key gets a `400` when it groups or filters on chat and session tags, so each child organization's Analytics API key is needed. In a filter such as the one below, both `cost_code` and `CC-4410` travel in the URL and can be logged:

```
tags[claude_apps][cost_code][]=CC-4410
```

Values for one key combine with OR, and different keys with AND. All of this holds because Claude Platform's Usage and Cost Analytics API (beta, `analytics-usage-cost-2026-08-24`) extends its project tag rules on request logs, keys and values, and parent keys to `claude_apps`.